A request for a colorized photo, or one phrased along the lines of "photo colorizer", "colorize black and white photos" or "colorize old photos", is the trigger described for one skill in a Claude marketplace plugin. According to its description, the output arrives as a finished file. That skill is colorize-photos, part of the Colorize Photos plugin.